An elevator-maintenance firm has picked Claude Managed Agents on Amazon Bedrock for its dispatch assistant. The only example its engineer has seen was written for the Claude API and begins with an organization identifier, and she wants to know what carries over.

For Amazon Bedrock, the Anthropic Terraform provider (`anthropics/anthropic`, in beta) takes three arguments in its provider block, here filled from declared input variables:

```hcl
provider "anthropic" {
  platform       = "bedrock"
  aws_region     = var.aws_region
  aws_account_id = var.aws_account_id
}
```

The `organization_id` line from the Claude API example is left out. The resource definitions need review too, because only the provider's Amazon Bedrock types may be used on this platform. Before running, she unsets `AWS_BEARER_TOKEN_BEDROCK`, since the provider stops when it is set, and runs Terraform as an IAM role, not an IAM user.